A home-repair chatbot handles mostly easy questions about paint and caulk, but now and then a conversation turns into a tricky wiring diagnosis. The owner wants to spend less on the easy turns and get better quality on the hard ones, even when both occur in one chat.

The Claude API's effort parameter fits. It offers levels that trade cost against quality, so the developer can choose where a request sits on that scale. Effort also interacts with thinking, so the two should be planned together. For chats that change in difficulty, there are two ways to change effort mid-conversation.

The levels, the cost and quality tradeoffs, the interaction with thinking and both mid-conversation methods are laid out at:

```
https://platform.claude.com/docs/en/build-with-claude/effort.md
```

A separate Claude Platform page covers per-message effort, which is requested with a system message and a beta header.